**Q: How do I decide between keeping our style-and-policy handbook in the prompt and letting Claude look things up?**

Moving a large reference document behind a tool or skill lets Claude retrieve sections on demand, so it no longer rides along in every Claude API prompt. Two signals say to keep it inline. One is usage: if most calls consult most of the handbook anyway, leave it, because a document in the cached prefix is cheap. The other is accuracy: if your eval shows misses on cases that hinge on rules the model now has to go looking for, retrieval is hurting you. Lookups also take extra turns. On Anthropic's cookbook workload, wrapping the manual in a tool matched the explicit cache-breakpoint configuration on cost and lost accuracy.